`managed-agents-2026-04-01` and `2026-10-21` are the header values shown in the curl example for deleting a Managed Agents session on Amazon Bedrock. The first is the beta value and is sent as `anthropic-beta: managed-agents-2026-04-01`. The second is the version string and is sent as `anthropic-version: 2026-10-21`. The call in question is the Claude API's beta Delete Session (Amazon Bedrock) endpoint, where both headers are optional.